**What a sandbox pod can connect to out of the box**

Public IPv4 destinations are open to a self-hosted Claude Managed Agents (beta) sandbox on Kubernetes unless you change the egress (outbound traffic) settings. Three groups of destinations are closed: private address ranges, the cloud metadata server, and whatever you put in `egress.clusterCIDRs`. The open part carries a risk. If an agent is prompt-injected, every address within its sandbox's reach is a place it can send the content it reads. These are the default network policies of Anthropic's `cma-sandboxes` Helm chart.